A backend engineer at a hotel chain is setting up the HTTP client for a Zoom chat integration. He needs to know which address every request starts with, and where he can confirm that a path he copied is the official one.

The Team Chat reference in the Zoom plugin (the file `team-chat.md` in the repository anthropics/knowledge-work-plugins) answers both questions. It gives the base URL for the Zoom Team Chat API, the prefix placed before each endpoint path:

```
https://api.zoom.us/v2
```

It names the canonical OpenAPI JSON as https://developers.zoom.us/api-hub/team-chat/methods/endpoints.json. The methods and paths in the reference are generated from the `paths` object of the official Zoom API Hub, so he can compare any entry, such as `GET /chat/channels`, against that JSON document. For authentication details, the reference links to a separate file, `authentication.md`.